A missing transcript should not be mistaken for an empty call. A meeting may be out of reach because the owner neither hosted nor attended it, or it may fall outside the one-month range that each request for a recordings list covers, in which case a second request for an earlier period is needed. Access is also read-only. For an unreachable meeting, Claude is to name it, request the owner's recording or notes, and never base a proposal on the unread call. These Zoom limits are set out in the proposal-builder skill of Anthropic's Small Business plugin.